Maribel is an associate at a firm that handles cross-border disputes. She already uses Claude during the working day, and a partner has asked her for quick research on an arbitration question before an afternoon call. She wants a specialist arbitration service that she can reach from inside Claude, and she cares most about getting answers fast.

The Claude marketplace on claude.com carries a listing that matches this need: Jus AI by Jus Mundi (Light Mode), described there as "AI-powered global arbitration intelligence". Adding it gives access to Jus Mundi's Light AI mode, which the listing says is built for speed. To get it, Maribel opens the listing at claude.com/marketplace/plugins/jus-mundi and chooses "Add to Claude", which opens in a new tab.